Zingage, a Claude-powered AI agent platform for home care agencies, is credited in Anthropic's case study with 35% biweekly revenue growth at a private pay agency, a Senior Helpers franchise. Revenue rose from $96K to $130K within six months of deployment. The case study attributes the gain to responding immediately to every client inquiry, after hours included, which captured business that had previously gone to voicemail or to a competitor.